**What Claude assumes, asks and avoids when exporting TRES Finance reports**

A user who names no currency or file format gets `"usd"` for `currency` and `"CSV"` for `outputFormat`. The report type is not assumed: it is confirmed before any trigger, along with the date range when the report needs one. Long values, namely addresses, transaction hashes, `identifier_In` entries and report IDs, stay complete wherever they are displayed or sent. Mutations that change TRES platform data are off limits, because the work is limited to reading and exporting. These rules govern `tres-report-create`, a skill in the TRES Finance plugin for Claude Code.